The same code change can be checked by an organization's AI security server in one setting and unseen in another. A local review started with `/code-review` in Claude Code is a governed request. Once the change is a GitHub pull request, the model calls of Code Review (research preview) aren't sent to the server. Neither are the pull request content, classifier prompts or tool calls of Claude Approvals (beta), even when a repository's custom classifiers run. This is where the boundary of Inference hooks falls for Claude Enterprise organizations.